**Q: I ran `/mcp__rooms__book_team_meeting next Monday` in Claude Code and the request asked for a room on "next". No error, nothing. What happened to Monday?**

Claude Code dropped it. Whatever you type after an MCP prompt's name is split at each space, so Claude Code gave `book_team_meeting` only the word `next` and discarded `Monday` without a warning. The saved message was then filled in with "next", which isn't a date.

An argument value that contains a space needs quotes around it. You can also sidestep the problem by giving a value that has no spaces, such as a date:

```plaintext
/mcp__rooms__book_team_meeting 2027-03-01
```